**`listen_addr` and `proxy.url`: how the tunnel client meets the proxy**

`listen_addr: ":8080"` sets where the proxy listens in the reference Docker Compose configs of a Claude Enterprise MCP tunnel. The tunnel client's `proxy.url` points to that port, with `allow_non_loopback: true` beside it. The proxy's `tls` block names its certificate and key, and each component has its own timeout.

```yaml
# config/mcp-proxy.yaml
listen_addr: ":8080"
shutdown_timeout: 30s
tls:
  cert_file: /data/tls.crt
  key_file: /data/tls.key
```

```yaml
# config/tunnel-client.yaml
proxy:
  url: http://mcp-proxy:8080
  allow_non_loopback: true
drain_timeout: 60s
```